A sliding window seemed tidy: whenever a new capture arrived, the catering company's menu-entry agent deleted the oldest one. Its developer then noticed that cached input was hardly ever reused.

Removing a screenshot invalidates the prompt cache, so removing one per turn invalidates it on every turn. In a loop that uses Claude's computer use tool, pruning should take out several older screenshots at once. A reasonable default is to prune every 25 turns and keep the last three screenshots each time.

Two conditions affect that default. If the screenshots exceed the stricter width and height limit that the Claude API applies to requests with more than 20 images, pruning has to happen often enough to stay at 20 or fewer. And on models with preserved thinking, pruning invalidates later thinking, so on-demand compaction (beta) is preferred there.